**Q: I tried jumping ahead to the operations step of Anthropic's clinical trial protocol skill and got an error instead of sections. What does it check before it will go on?**

Step 4 of the clinical-trial-protocol skill, in the anthropics/life-sciences repository, depends on earlier work. It shows an error if `step_3_status` in `waypoints/02_protocol_metadata.json` shows that Step 3 is not completed. It also shows an error if required protocol section files are missing:

```
Error: Required protocol section files not found.
Expected:
  - waypoints/02_protocol_foundation.md (Phase 2 output)
  - waypoints/03_protocol_intervention.md (Phase 3 output)

Please ensure Phases 2 and 3 are completed before proceeding to Phase 4.
```

Both errors ask you to complete the earlier phases first.